**Q: I'm new to estimated taxes. When Claude uses the tax-season-organizer skill, what income tax rate does it start from, and how does it get to the yearly total?**

A: The assumed bracket defaults to 22%, and the summary includes a note to confirm that bracket with your accountant. In this skill, part of Anthropic's Small Business plugin, the federal income tax section of the quarterly estimated tax summary shows three items: adjusted net income, the assumed bracket, and the resulting federal estimate. The next section, total estimated annual liability, is self-employment tax plus federal income tax. State taxes are excluded, and the summary lists that exclusion among its assumptions.